**A block that developers keep deleting**

At a logistics startup, the platform lead Tomás added a block for an unwanted MCP server to the repository's `.claude/settings.json`. A week later someone edited the file, the entry vanished, and Claude Code loaded the server again.

Claude Code accepts `deniedMcpServers` in all four settings files: user (`~/.claude/settings.json`), project (`.claude/settings.json`), local (`.claude/settings.local.json`) and managed, which is what the organization deploys. For servers that users add, the entries from every file merge into a single denylist, so his project entry worked for as long as it existed. The trouble was its location, since developers could remove it there.

To keep users from removing an entry, Tomás deploys it in managed settings:

```json
{
  "deniedMcpServers": [
    { "serverName": "filesystem" }
  ]
}
```

Developers can still list further servers in their own files, and those entries join the same merged denylist.